**Decagon and the Problem of Impersonal Automated Support**

Decagon is a software platform for customer support. It uses Claude to build AI agents that provide hyper-personalized service around the clock, 24/7. The platform connects to the ticketing systems and customer databases that an enterprise already has, which lets the enterprise offer white-glove support at scale. The work ranges from simple inquiries to complex processes that once needed human agents.

The company's starting point was a complaint about existing automation. Ashwin Sreenivas, Decagon's CTO and co-founder, put it this way in Anthropic's case study of the company: "Most automated solutions either point you to a generic help article or give you a list of steps to follow." In his view, even recent AI-powered tools feel impersonal and leave the customer to do all the work. Decagon saw an opening for something that behaves like a skilled support agent, one that understands the customer's specific situation and takes care of everything.

Decagon serves companies that sell to businesses (B2B) and companies that sell to consumers (B2C), across multiple industries. Eventbrite is an example on the consumer-platform side, and Rippling is an example in business software.

Sreenivas also offered a forecast of where this kind of support leads. He expects consumers to have hyper-personalized, on-demand help at any hour, "even at 2AM on Christmas morning." He expects businesses to be able to afford a white-glove experience for all of their customers. Human support agents, he predicted, can leave repetitive questions behind and concentrate on building relationships and on complex problems that call for empathy and nuanced understanding.